Because the buyer releases the quote-request package at a separate approval gate, and because its missing items are listed outside it, the package header does not change when something is outstanding. It reads `=== SUPPLIER RFQ PACKAGE — SENDABLE ===` in every case. Only emails to suppliers can be marked HELD. That limit on the label is part of step 9 in the Claude for Manufacturing plugin's `supplier-quote-request` skill.